**New to Go here! I'd love to add a little sample program to Anthropic's Go SDK repo. Where does it go, and how do I try it out?**

In the anthropics/anthropic-sdk-go repository, each new example goes at `examples/<your-example>/main.go`, where `<your-example>` is a directory name that you choose. The file declares `package main` and defines a `main` function:

```go
package main

func main() {
  // ...
}
```

Run it with `go run` and the path to the directory:

```sh
$ go run ./examples/<your-example>
```

Much of the Anthropic SDK for Go is generated code, but CONTRIBUTING.md notes that the generator does not modify files in `examples/`, so you can add yours freely.